**Q: We're choosing a runtime for Claude Commerce Agents. My understanding is that the merchant approval gate applies no matter which one we pick. Correct?**

Correct. Fencing, provenance gates, caps, memory validation and the merchant approval gate all run inside the tool call, so they hold on all three paths: the Messages API, the Agent SDK and Managed Agents. Two things fall outside that group: the analysis budgets and memory extraction are runtime features.

The file `docs/safety.md` in the anthropics/commerce-agents repository lists each rule with its module and the paths it covers, along with what a deployment adds first. Be aware of two conditions in the shipped code: the examples have no authentication, and the MCP servers bind to loopback.